For `temperature`, Claude's OpenAI SDK compatibility layer defines a range of 0 to 1, both ends included. A larger number does not cause a failure; the layer caps it at 1. Smaller numbers depend on the model: Claude 4.7 and later models and Claude Mythos Preview respond with a 400 error to any value under 1. Requests to those models should leave the field out altogether.